A support engineer named Tomás has a long troubleshooting chat with his company's internal agent. It went wrong at the fifth message, and he wants to restart from the fourth without dragging the bad turns along. The tool's developer had planned to trim a copy of the transcript by hand.

The Claude Agent SDK for Python (`claude-agent-sdk` v0.1.51 or later) makes that unnecessary. `fork_session()` normally copies a session's full history into a new session, but passing `up_to_message_id` branches from a chosen point. The fork holds the original transcript up to and including that message. The value is a message UUID, which each item returned by `get_session_messages()` carries in its `uuid` field.

```python
from claude_agent_sdk import fork_session, get_session_messages

messages = get_session_messages(session_id, directory=PROJECT_DIR)
fork = fork_session(
    session_id,
    directory=PROJECT_DIR,
    up_to_message_id=messages[3].uuid,
)
```

Here the fourth message is the last one kept in the fork, and the original session stays untouched.